**Does switching platform or model change access to spend caps?**

Moving an agent among the Claude API, Claude Platform on AWS, and Claude Models on Google Cloud (Anthropic managed) keeps hard per-session dollar caps available, in beta on all three. The beta status also holds across every Managed Agents model, although creating a capped session fails with a 400 error if it references a model with no public list price. The feature is the Claude Managed Agents session budget, and the beta header it needs is `managed-agents-2026-04-01`.